**Do we file an access request for EFS on Claude Platform on AWS?**

*We're already an approved company and want to offer Enterprise Frontier Safeguards to our customers through Claude Platform on AWS. I assumed every platform needs its own access request. Where do I submit it?*

There is nothing to submit. An approved company can skip the access request for Enterprise Frontier Safeguards (EFS) on Claude Platform on AWS, and the same exemption holds on Claude Models on Google Cloud (Anthropic managed). It depends on your company being approved, which yours is. Setup work remains, though. An admin accepts the terms first, and your Anthropic account team then supplies the rest of the steps.